**Trading a signed JWT for an access token**

Agents need access tokens, and a self-hosted Claude Managed Agents deployment gets them by exchange. It signs a JSON Web Token and presents it to an OAuth authorization server, with `resource` naming the MCP server and `scope` stating what is requested. The request uses the JWT bearer grant type defined in RFC 7523. A draft specification governs the token's `typ` header, which reads `oauth-wag+jwt`. That draft is titled Workload Authorization Grant, and the signed token is called a workload authorization grant.